The working groups of the Model Context Protocol (MCP) project, which are the groups that build concrete solutions, are MCP Apps, Core Primitives, File Uploads, Filesystems, Governance, Infrastructure, Inspector V2, Interceptors, Progressive Disclosure, Registry, SDK, Server Card, Skills Over MCP, Tasks and Events, and Transports. These fifteen are separate from MCP's interest groups, which identify and discuss problems.